**`defaultMode` and `claudeCode.initialPermissionMode` for plan mode**

`defaultMode`, set to `plan` under `permissions` in `.claude/settings.json`, makes plan mode the default for a project's Claude Code terminal sessions:

```json
{
  "permissions": {
    "defaultMode": "plan"
  }
}
```

This project setting doesn't reach conversations that the Claude Code VS Code extension starts, because they don't read project settings for the starting permission mode. For those conversations, set `claudeCode.initialPermissionMode` to `plan` in your VS Code user or remote settings.